**Individual usage and power users in Claude Code usage analytics**

Individual usage is the user-level metric in Claude Code usage analytics. It lists each team member's email address with their total lines of code accepted for the current month, and it supports searching for a person or clicking "Export" to generate a CSV. Watching these per-person patterns helps an organization identify power users, who can then share best practices with the broader team. The analytics are offered on Team plans, Enterprise plans and the Claude Console, and not on individual Pro, Max or Ultra plans at this time.